**Who configures Amazon Bedrock for the desktop app**

An employee working in a copy of Claude Desktop that their organization installed goes to the administrator to get Amazon Bedrock configured. A person who installs the app on their own does the job personally, working through the single-machine setup steps and typing in the Amazon Bedrock connection and model values. In both situations the thing being configured is the app, and that app-level configuration is what lets the **Code** tab of Claude Desktop use Amazon Bedrock.